A plugin's `agent` setting was deprecated in Claude Code 2.1.323. Deprecation did not switch it off: the setting still applies. What changed is that Claude Code now warns about it in three places, namely at startup, in the output of `claude plugin list`, and in the output of `claude plugin validate`.

```bash
claude plugin list
claude plugin validate
```

Either of these commands shows the warning for a plugin that uses the `agent` setting.